**GKE 1.36.3-gke.1767000 or later: order of upgrade and move**

On GKE 1.36.3-gke.1767000 or later, combining a self-hosted Claude Managed Agents release upgrade with the move to Agent Sandbox `v1beta1` changes how the two Helm charts are handled. Upgrade the server chart, `cma-server`. For the sandbox chart, `cma-sandboxes`, don't run the `helm upgrade` from the upgrade guide. Follow the migration path for your GKE version in its place.